Priyanka is a junior on-call engineer experimenting with an incident assistant. Its diagnoses all sound equally sure, so she cannot tell a well-supported conclusion from a guess, and she doesn't know what to check next if it is wrong.

The SRE / Incident Response Agent breakout in Anthropic's agent-sdk-workshop repository suggests a confidence calibration line for the system prompt, the agent's standing instructions:

```text
State confidence as high/medium/low and say what evidence would change your mind.
```

The line asks for two things. One is a rating on three levels, and the other is the evidence that would overturn the diagnosis. Priyanka can try it on the breakout's mock checkout incident, which is designed to lead from a deploy to an error spike, runbook RB-001 and a rollback recommendation, and see what rating the agent gives that path.